Four duties fall to the program a developer writes when Claude is asked to operate a desktop: accept the actions Claude requests, perform them in an environment the developer controls, collect what resulted (a screenshot or a command's output, for instance), and pass that back in the next request. These duties exist because Claude has no direct link to the machine, so everything it does or sees there goes through the application. This arrangement is how the computer use tool, declared as `{"type": "computer_toolset_20260801"}`, works.